**Deciding whether Claude Code needs a PATH fix**

When `claude` isn't found on macOS or Linux and the Claude Code program file exists, you face two possibilities. Either `~/.local/bin` is absent from PATH and must be added, or it is present and conflicting installations are the next suspect. An empty result from the command below signals the first case. A printed line such as `/home/you/.local/bin` or `/Users/you/.local/bin` signals the second.

```bash
echo $PATH | tr ':' '\n' | grep -Fx "$HOME/.local/bin"
```